An address written as `" file:"`, with a leading space, can slip past a scheme check even though the space is gone by the time the scheme is read: the browser discards it, or a `strip()` call in the driver does. Control characters are dropped in the same way. In the browser toolset (`browser_toolset_20260801`) of the Anthropic Python SDK, the defense belongs in `url_policy`, which receives the model's untrimmed string and can reject these characters outright by raising `ToolError`.

```py
import re
from anthropic.tools import ToolError
from anthropic.tools.browser import BetaURLContext

def policy(_context: BetaURLContext, url: str) -> None:
    if re.search(r"[\s\x00-\x1f\x7f]", url):
        raise ToolError("blocked: the address contains whitespace or a control character")
    # scheme and host checks follow
```